Five identity providers get prefilled help during guided Workload Identity Federation setup in the Claude Console: Kubernetes, Microsoft Entra ID, Google Cloud, AWS and GitHub Actions each have a tile supplying the issuer URL pattern and supported match fields. In the step that follows, the Connect workload wizard collects the issuer configuration, the conditions incoming JWTs must match, and names for the new service account and rule. A standards-compliant provider outside those five, such as Okta or SPIFFE, is set up by selecting **Custom OIDC**.